**Decision guide: picking a k12-teacher-skills rubric and a way to score it**

The rubrics in the `evals` directory of anthropics/k12-teacher-skills serve a stated aim: AI-generated instructional materials that can be explained and tied to authoritative sources. Each output is meant to trace back to validated academic standards, learning science research and high-quality instructional materials, and not to an approximation of them. Two choices come before scoring.

**Which output is being evaluated?**

- If it is a lesson adapted into tiers, use `differentiation.csv` in `k12-lesson-differentiation/rubrics/`, which holds the tiered differentiation criteria.
- If the question is the model's clarification behavior, use `clarifying_question.csv` in that same folder.
- If it is a lesson-prep output, use `internalization.csv` in `k12-lesson-prep/rubrics/`. It covers both the prep conversation and the prep note written for the teacher only.
- If it is a check for understanding, use `math.csv` in `k12-check-for-understanding/rubrics/`. That file looks at the quality of the items, the misconception-based distractors and the teacher guide.
- If it is a newly created lesson plan, look in `k12-lesson-plan-creation/rubrics/`.

**Who or what will score it?**

Every criterion captures one specific aspect of an LLM-generated classroom artifact, and three scoring routes are open. The criteria were designed for LLM-as-judge prompts, where a language model does the grading. Human evaluators can also apply them, and they can be adapted for deterministic scoring.

Choosing the LLM route means either doing some manual setup or feeding the rubrics into an existing eval harness. The starting point is a set of lesson materials, which the repository's skills can produce. Those materials go to an LLM along with the matching rubric CSVs and a judge prompt, and the model assigns `0` or `1` for each criterion.